**What does `CMA_DOCKER_SOCKET` control, and when would I need to touch it in self-hosted Claude Managed Agents?**

On the Docker Compose stack, that `.env` variable tells the workers where the Docker daemon's socket is. Workers are the processes that run sessions in sandbox containers. You need the variable when a worker can't reach the socket, because the worker then exits with a message that names `CMA_DOCKER_SOCKET`. The visible symptom is an agent that replies while its tool call never finishes. Confirm it with `docker compose logs sandbox`, set `CMA_DOCKER_SOCKET` in `.env` to your daemon's socket path, and run this again:

```bash
docker compose up -d
```

Use the terminal reserved for `docker compose`. In the `ant` terminal, the exported variables would be passed to the server and make it call itself.